**Same company, two Anthropic organizations. Aren't our user profiles visible to both automatically?**

No. Common ownership doesn't by itself let one organization use another's user profiles, which are the per-end-customer records identified by `uprof_` IDs. Suppose you create a user profile in your Claude API organization and then send its ID from your organization on Claude Platform on AWS. The request and the user profile come from different organizations, so the ID check can fail with a `400` of type `invalid_request_error`.

Your Anthropic account team can have one organization share its user profiles with the other. Microsoft Foundry deployments hosted on Anthropic follow a different rule: the organization holding the Foundry resource has to be linked to the one that created the user profile.